# Annotated session: a price list that finishes behind a screenshot

Here an application drives Claude's browser use tool (`browser_toolset_20260801`) in its own browser. A `browser_state` block is the structured report of tabs and side effects that the API converts to text.

**Call 1: click on `ref_8`, "Download price list (CSV)".** The result's block carries `download_started` with `download_id` `"dl-1"` and the URL the file is finally served from, after redirects.

**Call 2: `screenshot`.** The file finishes during this call. The result holds the image, the text `Screenshot captured.`, and a block with the full `tabs` list and:

```json
"state_changes": [
  {
    "type": "download_completed",
    "download_id": "dl-1",
    "url": "https://example.com/pricing/price-list.csv",
    "path": "/home/user/downloads/price-list.csv",
    "size_bytes": 48213
  }
]
```

*Note on `path`:* it appears because the bash tool in this environment can read that location. `file_upload` access would justify it too. With no such tool, drop `path` and let `dl-1` identify the file.

*Note on order:* Claude receives the text, a blank line, then the download lines in entry order, and only after them any Tab Context footer (the API's summary of open tabs).

```text
Download completed with download_id: dl-1, URL: "https://example.com/pricing/price-list.csv". Saved to "/home/user/downloads/price-list.csv". Size: 48213 bytes.
```

**Variation A: no text beside the image.** Because the block reports a download, the API supplies the lines as their own text block, and the footer can follow them. Had the block reported only a tab change, nothing would be rendered or remembered until a later result carried both text and `browser_state`. A short caption beside the image avoids that delay.

**Variation B: call 2 is `zoom`.** The download line still renders, as it does on every kind of member result, tab-management results included. The footer never renders on `zoom`.